**Decision guide: checking whether a Claude model accepts thinking turned off**

The beta Models API has an object, `BetaThinkingTypes`, that lists which `thinking.type` values a model accepts on requests. Two of those values switch thinking off. The questions below lead through the check.

**Which type fits?** Both `disabled` and `between_tools` turn thinking off. Choose `between_tools` if any short progress updates that the model writes between tool calls should come back as thinking blocks.

**Can one key be inferred from another?** No. Each key is to be read on its own. The API reference's example is that `enabled` can be false while `disabled` is true, so look at the key for the type you plan to send.

**What if that key is false?** Do not send the type. For both `disabled` and `between_tools`, false means exactly that a request sending the type gets a 400 from that model.

**What if the model has no thinking support at all?** Its `disabled` key is true.

**Does true guarantee success?** It does not. A request with `disabled` or `between_tools` can still be rejected for another reason, and the reference names one: an effort level that the model does not allow with thinking off.

**Where are effort levels reported?** `BetaEffortCapability` covers effort (reasoning_effort). It has an overall `supported` boolean and entries for `low`, `medium`, `high`, `xhigh` and `max`, of which only `xhigh` can be null.